**Q: We want to see who belongs to a Zoom Phone monitoring group and then add a few people to it. Which granular scopes go with those two calls?**

Reading the membership and adding to it use two scopes whose resource names differ slightly. Per the granular OAuth scopes reference in the Zoom plugin for Claude (anthropics/knowledge-work-plugins), the pairings are:

```
Get members of a monitoring group
  phone:read:list_monitoring_group_members:admin
  phone:read:list_monitoring_group_members:master

Add members to a monitoring group
  phone:write:monitoring_group_member:admin
  phone:write:monitoring_group_member:master
```

The read scope's resource is `list_monitoring_group_members`, plural and prefixed with `list_`. The write scope's resource is the singular `monitoring_group_member`, even though the endpoint is named "Add members". Each call is listed with both an `:admin` and a `:master` form.